Waiting for a developer's answer doesn't always pause the runtime meter in Claude Managed Agents. Time in the `idle` status isn't counted, but a pending tool call need not make a session idle: if other work is still under way, the status can remain `running`, and running time is what session runtime charges for. The sessions that behave this way are the ones with async tools, so a slow reply to such a tool call is billed time while the other work goes on.